**When someone installs one of my plugins, is the part after the @ my repository name?**

It isn't taken from the repository. In Claude Code, the install command combines two values from your `marketplace.json` catalog. The part before the `@` is the `name` of the plugin's entry, and the part after it is the top-level `name` of the marketplace.

So if your catalog's top-level `name` is `your-marketplace` and it has an entry whose `name` is `code-formatter`, users who have added the marketplace run:

```
/plugin install code-formatter@your-marketplace
```

When you write install instructions, copy both values from `marketplace.json` itself.